Someone reviewing a revision of the Model Context Protocol (MCP) specification for features that are being retired or have been deleted can look beyond the Major, Minor, and Other entries. The revision's `changelog.mdx` has two more standing headings for those events: deprecations go under "Deprecated" and removals go under "Removed".